Healthcare AI and financial services model risk management are examples of areas that require specialized knowledge, and in such areas a gap analysis from Anthropic's claude-for-legal repository is no replacement for sector-specific legal counsel. The analysis also stops at planning: it lays out fixes without carrying them out. Both limits are stated by the reg-gap-analysis skill, which belongs to the ai-governance-legal plugin.